`analytics_api_enabled` and `api_workbench_feedback_collection_enabled` are Boolean settings in the effective organization settings that Anthropic's Compliance API returns from `GET /v1/compliance/organizations/{organization_id}/settings`. The first tells whether the Analytics API is on, and its admin setting is labeled "Analytics API". The second tells whether members of a Claude Console organization can rate responses in the Workbench and share that feedback with Anthropic.